**Thinking titles: status, models and setting**

Thinking titles are in beta on Claude 4 and later models, and the setting that requests them is `display: "titles"`. With it, Claude Sonnet 5.6 can stream short titles that state what it is working on, which gives an application's interface something to show as progress. The titles come in place of the thinking summary, so they substitute for it instead of accompanying it.